**by_wallet inventory rules in tres-erp-rule-suggestions**

`by_wallet` is the cost basis mode in which the tres-erp-rule-suggestions skill of the TRES Finance plugin organizes inventory by wallet. Its ERP inventory rules take `wallet` as the primary condition and can optionally add `asset_class` for wallets that hold multiple asset types with different accounts. The skill gives two patterns, a wallet + asset rule and a catch-all per wallet:

```
wallet=0x... + asset_class=Ether → inventory_account=<ETH account>
wallet=0x... → inventory_account=<default for this wallet>
```